A config fix applied by hand can vanish within hours when deployment automation applies its template again and overwrites the change. The manual edit is still useful for buying time, but the lasting version of the fix is the one written into the template. This warning closes the list of extracted rules in `skills/triage/references/deploy-rollout.md`, the deploy-rollout triage reference in Anthropic's On-Call Kit.